Lukas maintains a property firm's portal and hits an odd bug: team leads who may view everyone's Zoom meetings are blocked from a page that only asks for permission to view meetings, because the permission strings differ.

The `roleHasScope(role, requiredScope)` function in the Zoom plugin's authorization-patterns reference (partner-built `zoom-plugin`, anthropics/knowledge-work-plugins) handles this in an app's own backend. It looks the role up in `ROLES`, the example object mapping roles to their OAuth scopes. An unknown role returns false. Otherwise it returns true on an exact match, or when an `:admin` scope matches after `:admin` is removed, so `meeting:read:admin` covers `meeting:read`.

```javascript
function roleHasScope(role, requiredScope) {
  const roleConfig = ROLES[role];
  if (!roleConfig) return false;
  
  return roleConfig.scopes.some(scope => {
    if (scope === requiredScope) return true;
    if (scope.endsWith(':admin')) {
      const baseScope = scope.replace(':admin', '');
      if (baseScope === requiredScope) return true;
    }
    return false;
  });
}
```